Something is still listed in the namespace at a fitness app company, even though the Secrets are gone. The cluster used to connect Claude to the class schedule, and an early setup attempt there had failed.

After deleting the Secrets of a removed Claude Enterprise MCP tunnel Helm install, verify the result:

```bash
kubectl -n mcp-tunnel get pods,secrets
```

The list should show nothing from this install, apart from any renewal pods that stay on Argo CD. If a failed setup Job or its pods remain, remove the Job and its objects:

```bash
kubectl delete job,sa,role,rolebinding,netpol -n mcp-tunnel \
  --field-selector metadata.name=mcp-tunnel-setup
```

With Argo CD, an object may stay after that. Remove its `argocd.argoproj.io/hook-finalizer` finalizer, for example with `kubectl edit`. Use the departing install's own cluster context and name throughout.